Some applications on the Claude API need Claude to edit files and also use other Claude tools within the same request. That combination is supported for the text editor tool, the Anthropic-defined tool named `str_replace_based_edit_tool`. A developer who combines tools counts the extra tokens for every tool included in the request, since the editor's overhead is only one part of the total. The developer also confirms that the tool version chosen fits the Claude model that will handle the request.